A crime-fiction writing tool runs Claude Sonnet 5.5 on Claude Models on Google Cloud (Anthropic managed). Its developer has written a hand-made wrapper that notices a refused request and tries again another way, and she would prefer the platform to handle this.

Server-side `fallbacks` is in beta on this Anthropic-operated platform, including the `"default"` form on Claude Sonnet 5.5. The request carries this field:

```json
"fallbacks": "default"
```

The `"default"` form uses the beta `server-side-fallback-2026-07-01`.

A backup path exists if the API rejects the field. In that case the developer drops `fallbacks` from the request and uses the SDK's `BetaRefusalFallbackMiddleware`. Google's Vertex AI is a different platform and does not support server-side `fallbacks`, so this advice applies to the Anthropic-managed platform.